# Review Notes: A Change to an Official MCP Extension

This hypothetical review covers a pull request against an official Model Context Protocol (MCP) extension, which is a versioned specification document kept in an extension repository. The comments apply the rules of SEP-2133 (created 2025-01-21, now a historical record; the current MCP specification is authoritative). The pull request adds an extension setting, makes it required, renames an existing field and keeps this identifier:

```
io.modelcontextprotocol/oauth-client-credentials
```

**Comment 1: having a setting is fine.** Extensions may have settings, sent in client/server messages, that provide fine-grained configuration.

**Comment 2: blocking, the identifier has to change.** A new required field and a renamed field are both on the list of breaking changes, together with removed fields, changed field types and altered semantics of existing behavior. The test is whether an existing compliant implementation would fail or behave incorrectly. Breaking changes MUST use a new identifier, for example:

```
io.modelcontextprotocol/oauth-client-credentials-v2
```

**Comment 3: blocking, fix the requirement wording.** The draft says clients "really need to" send the setting. Extension specifications MUST use the same language as the core specification, meaning BCP 14, RFC 2119 and RFC 8174. The text SHOULD also read as though it were part of the core specification.

**Comment 4: who is responsible.** Day-to-day governance of this repository and its extensions belongs to the maintainers named in its MAINTAINERS.md, whom the core maintainers appointed. Ultimate authority stays with the core maintainers, who can modify, deprecate or remove any official extension.